Closings at Marcus's brokerage slip when small steps get forgotten. As team lead, he wants every deal and every buyer's offer to carry a list of steps that gets ticked off, and he would like to know what Claude's marketplace offers for that.

The BoldTrail BackOffice plugin for Claude lists a group of checklist and task tools. For putting checklists on a transaction there are two names, the singular `add_transaction_checklist` and the plural `add_transaction_checklists`. A further tool, `create_transaction_checklist_task`, is named for creating a task on such a checklist, and `delete_transaction_checklist` for removing a checklist.

Buyer offers appear separately, with `apply_buyer_offer_checklist_template`. For finishing work, the plugin lists `complete_transaction_task` and `complete_buyer_offer_task`. Marcus would also find `approve_task_exemption` among the listed tools.